The customer-inquiry-intake skill, part of Anthropic's Claude for Manufacturing plugin in the anthropics/claude-plugins-official repository, sorts the gaps in an RFQ (a customer's request asking what a job would cost and when it could be delivered) into two separate lists called registers. The missing register holds requirements that were never stated, and each of those calls for a question to the customer. The ambiguous register holds requirements stated two different ways, which call for a decision instead. Both registers explain why each item matters, and the ambiguous one also lists every value that was found, along with its source.